Before Anthropic trusts the proxy at the far end of a Claude Enterprise MCP tunnel, that proxy's server certificate has to pass verification in the TLS session. Revoked or expired certificates don't count toward that check, and a tunnel with nothing to verify against gets no connection from Anthropic at all. What the server certificate is verified against is the set of certificate authority (CA) certificates belonging to the tunnel. The private keys behind the CA and the server certificate stay with your organization.